The Zoom plugin's Contact Center forum-questions reference opens with "Fast Routing Questions (Ask First)", five things to establish at the start:

- Surface: Contact Center app in the Zoom client, web SDK/campaign embed, Smart Embed, or REST API workflow.
- Runtime: web, Android or iOS, and the exact SDK version.
- Auth context: app type, scopes, token owner and Contact Center admin role.
- Resource target: queue/flow/engagement IDs and expected channel (`voice`, `video`, `chat`, callback).
- Failure proof: exact endpoint or event, full response code and message, one representative payload.